**Reading a name shaped like `mcp__<server>__<tool>`**

`mcp__<server>__<tool>` is the pattern of the `name` field on a `tool_use` block when a Cowork or Claude Code session calls a connector, meaning an MCP server's tool. It appears in local session transcripts from the Compliance API, which is available to Claude Enterprise organizations for sessions run on users' machines. These calls need no special block type: MCP calls and their results are normalized into `tool_use` and `tool_result`, as are the calls and results of most server tools.